**Pulling Claude usage and cost with Google Cloud credentials**

Teams on Claude Models on Google Cloud (Anthropic managed) can retrieve historical token usage and cost without an Admin API key. They authenticate with Google Cloud credentials and send requests to the organization-level base URL, where both endpoints of the beta Usage and Cost Analytics API are served. Access is granted per endpoint. A caller reading cost from `/cost` must hold the IAM permission `costAnalytics.list`, while a caller reading token counts from `/usage` must hold `usageAnalytics.list`.